**I've re-sorted my funder spreadsheet a dozen times and still can't choose. By amount, by deadline, by odds... is there something in Claude.ai that helps with this?**

Yes. Claude Academy describes a use case for Claude.ai called "Work through grant options in chat," aimed at exactly this problem. Any single sort order brings one dimension forward and buries the others, so re-sorting never shows the whole decision. Ask Claude in chat instead, and it plots every funder in one view covering odds, award, deadline and effort. From there you filter, try out scenarios, ask Claude for a prioritization, and narrow the list together until a shortlist takes shape. Claude Academy lists it as a research task of about 15 minutes.